An engineer on a recipe-assistant app tried to speed up his Claude API calls in one afternoon. He swapped the model, trimmed the prompt and capped the output, all in a single commit. Replies got faster, but some recipes got worse, and he cannot tell which edit caused either effect.

The Claude Cookbook notebook "latency optimization on the Claude API" demonstrates a more orderly method. After building a latency eval for a sample agent, it applies one technique at a time for reducing latency, the time taken to process a prompt and generate output. It also checks that output quality stays above a threshold.

He can run the notebook from https://platform.claude.com/cookbook/latency-optimization-latency-optimization and copy the pattern for his app: revert the commit, make a single change, measure speed, and compare recipe quality against a minimum level before moving to the next change.